**Q: More than 128 tickets to embed with VoyageAI. How does the Claude Cookbook classification guide handle that?**

It loops in batches. The Python `VectorDB` class in "Classification with Claude" sets a batch size of 128, calls the `voyage-2` embedding model once per slice of texts, and then flattens the per-batch lists into one list of embeddings (the vectors used later for similarity search). Here `self.client` is a `voyageai.Client`, and each item in `data` has a `text` field.

```python
texts = [item["text"] for item in data]
batch_size = 128
result = [
    self.client.embed(texts[i : i + batch_size], model="voyage-2").embeddings
    for i in range(0, len(texts), batch_size)
]
self.embeddings = [embedding for batch in result for embedding in batch]
```

The flattening step keeps one embedding per text, in the same order as `self.metadata`, which stores the original items.